# Decision guide: may a skill read another matter's files?

This guide applies to the product-legal plugin in Anthropic's claude-for-legal repository. Its matter-workspace skill stores each client engagement, called a matter, in its own folder under `matters/`, and it sets rules for when a skill working in one folder may read another.

**1. Check the flag.** The practice-level CLAUDE.md contains a `Cross-matter context:` flag, which is `off` by default.

**2. If the flag is `off`, the answer is no.** The matter-workspace skill states that a skill working in matter A "never reads" files in `matters/B/` for any other `B`. It calls this "the confidentiality guarantee the setting exists to provide."

**3. If the flag is `on`, look at what the user asked.** Reading across matter folders is allowed only on an explicit request, such as "compare our position on liability caps across the last five vendor matters". Without a request for a cross-matter view, the default remains to load the active matter alone.

**4. See what the matter itself records.** Each `matter.md` ends with "Notes on confidentiality". A matter at the heightened or clean-team level uses that section to explain why it has that level, who may see its files, and whether cross-matter context is permissible even when the flag is globally on.

**What the skill leaves to others.** The matter-workspace skill makes no judgment about whether cross-matter access is appropriate; it reads the flag and obeys. Its role in writing is similarly narrow. It does not auto-route outputs: the substantive skill doing the legal work decides where to write, and matter-workspace only tells it which folder is active, never what to put there.